`.claude/settings.json` is a file that the `code-migration` skill in the Claude Code Migration Kit reserves for the human to install, from `templates/settings.json`. Once Step 1 (the map and the rules) is signed off, Claude is told to confirm that the human has installed it and never to install it itself. Claude then runs `prompts/03-stress-test.md`, the stress test of the rules, and that prompt verifies the installation.